How much Claude may do with a user's Neon projects depends on a choice made at connection time, between read-only access and full access. The choice appears during OAuth authorization, the method used to connect. Users are also told to review and authorize every action before it is executed. These terms are set out in the Claude marketplace listing for the Neon connector.